**Shipping address as a tool argument**

*My Claude Platform agent sends replacement orders, and Claude fills in the delivery address when it calls the tool. Some of my tools are async. I can't see what's wrong with that.*

An address in Claude's call may have come from text you don't control, such as a ticket or an email carried in tool output. An attacker who can influence that text might embed instructions that try to redirect Claude.

For a risky step, don't use a payee, address or URL straight from the call. There are two safe designs. The tool can take an ID, which your code resolves to the address in your own records. Or the tool can take the value, and your code checks it against a list that your application keeps.